**Q: Rootly plugin for Claude: can it vet a PR before I ship?**

Yes, through its `deploy-check` skill, which is meant for use before deploying something such as a branch or a PR (pull request). The skill assesses the proposed deploy using four kinds of input: the diff, the review and test evidence, the rollout safeguards, and the incident context from Rootly. Its result is one of three recommendations, GO, CAUTION or NO-GO, and it gives reasons for the one it chooses. `deploy-check` is one of seven skills in the Rootly plugin listed in the Claude marketplace.